**Python 3.11, SDK 0.74.1 and an API key**

An environment with Python 3.11 or higher, the Anthropic SDK at version 0.74.1 or later, and an Anthropic API key meets the tooling requirements for trying SDK-based automatic context compaction, which compresses an agent's history when token usage passes a threshold. A developer should also know the basics of tool calling and agentic patterns. These are the prerequisites of the Claude Cookbook's November 24, 2025 recipe titled "Automatic context compaction", which covers the `compaction_control` parameter.